**Q: I'm new to MCP and a little wary. If a server pops up a form asking me for details, does the app I'm using do anything to protect me?**

Yes. Those forms come from elicitation, the Model Context Protocol (MCP) feature that lets a server request information from you. The MCP client, the component inside your app that handles the connection to that server, protects your privacy in two ways: it warns about suspicious requests, and it lets you review form data before sending it.

Servers have a rule to follow as well. They must not use forms to request sensitive information such as passwords, API keys, access tokens, or payment credentials. You can also decline a request or dismiss it without choosing, and the server should then not carry out the action.